**Inline policy names and trust statement Sids for the EFS bucket roles? Need exact strings for a script.**

For five of the seven roles in the Enterprise Frontier Safeguards (EFS) CloudFormation template for a customer-held Amazon S3 bucket, each role has a single inline policy named after its job:

- ingest: `anthropic-ingest`
- read: `anthropic-read`
- maintenance: `anthropic-maintenance`
- media-erasure: `anthropic-media-erasure`
- verify: `anthropic-verify`

The policy names contain neither `efs` nor the `RoleDigest` value, unlike role names such as `anthropic-efs-${RoleDigest}-read`.

All five trust policies hold the same pair of statement IDs. `AnthropicRolesAssumeWithExternalIdAndPurpose` allows `sts:AssumeRole`, and `AnthropicRolesNameTheirPurpose` allows `sts:SetSourceIdentity`.